**Five mistaken beliefs about unlinking in Linked billing**

Linked billing belongs to Claude Platform OAuth, a beta service whose behavior can change. A customer approves your app, and a connection then ties their Claude organization to a user profile in yours so that requests can bill them.

*"Unlinking removes the profile."* The profile survives and reads **Unlinked**. You can go on serving that customer at your own expense with `bill_to: "self"`. When they come back, use the profile they already have for the new approval, because a second profile would divide their usage history.

*"Unlink always affects one app."* On the User profiles page of the Claude Console it does more. Whether you pick it from a profile's row menu or from the top right of the profile's page, every connection between that profile and your apps ends, and test apps count.

*"Anthropic tells the customer for me."* An unlink from your back end, through `auth.claude.com` or the Claude API, triggers an email to the customer's Admin and Billing members. A Console unlink triggers none. Sending and delivery aren't guaranteed, so inform the customer yourself each time.

*"A fresh approval cancels the old access token."* It leaves the old token unrevoked. A connection approved without the `offline_access` scope has no refresh token, and a repeat approval with the same `scope` is the normal way to get a new access token. After an access token leak, though, the unlink has to come first.

*"A successful revoke call means something was revoked."* Read `revoked_connection_ids` in the response from `https://auth.claude.com/v1/oauth/revoke`. If it's empty, nothing was found to end, usually because the connection was already over or the ID was unknown. Check whether the customer is linked to confirm.